**Q: I'm writing my first subagent for a Claude Code plugin. What am I allowed to put in the block at the top of the Markdown file?**

That block is the frontmatter, and a plugin agent supports these fields in it: `name`, `description`, `model`, `effort`, `maxTurns`, `autoCompactWindow`, `tools`, `disallowedTools`, `skills`, `memory`, `background`, `omitClaudeMd`, `isolation`, and `color`. It also supports the `cacheTtl` key of `experimental`.

`isolation` accepts exactly one valid value, `"worktree"`. A small example saved as `agents/security-reviewer.md` looks like this:

```markdown
---
name: security-reviewer
description: Reviews code changes for security issues.
model: sonnet
---

You are a security reviewer. Read the changed files and report risks.
```

Claude Code ignores `permissionMode`, `hooks`, `mcpServers`, and `initialPrompt` in plugin agent files.